**Q: We run a third-party deployment of Claude Desktop. When we push a configuration change that needs a restart, how long can people put it off?**

One hour, unless you set otherwise. Claude Desktop v1.40609.0 (2026-08-27) added `relaunchEnforcementHours` for third-party (3P) deployments. When a served configuration change needs a restart, the key sets how many hours users may keep running on the previous configuration, from 0 to 336. Leaving it unset means 1 hour. For a one-day grace period:

```json
{ "relaunchEnforcementHours": 24 }
```

At the deadline Claude shows a restart dialog, and it restarts on its own after 2 minutes of inactivity. The key applies to served configuration only.